**File entries in the `resources` list**

The `resources` list passed to `client.beta.sessions.create` in Claude Managed Agents (beta) mounts files into a session. A file entry has three keys: `"type": "file"`, a `file_id` from an earlier upload, and a `mount_path` where agents find the file, for example `/mnt/user-data/pricing_rules.md`. The ID comes from `client.beta.files.upload`, whose `file` argument is a tuple of filename, encoded content and MIME type. This Python SDK helper does both steps for each file.

```python
resources = []

def mount(path, content):
    f = client.beta.files.upload(
        file=(os.path.basename(path), content.encode(), "text/plain")
    )
    resources.append({"type": "file", "file_id": f.id, "mount_path": path})

mount("/mnt/user-data/pricing_rules.md", PRICING)
```